A language-learning startup generates long graded readers from a Python batch job. The developer prefers a plain call that returns the whole story at once, and wonders how high the output limit can go before that style stops working.

In the Anthropic Python SDK, `max_tokens` values above about 21k require streaming. A value of 20000 stays below that line, so a non-streaming call can use it and then check whether the model's context window filled up first:

```python
client = anthropic.Anthropic()

response = client.beta.messages.create(
    model="claude-opus-5-6",
    max_tokens=20000,
    messages=[{"role": "user", "content": "Write a long graded reader from this vocabulary list..."}],
)

if response.stop_reason == "model_context_window_exceeded":
    print("Response reached model's context window limit")
```

When that branch runs, the story is valid but truncated by the context window. The API can return this stop reason on Claude 4.5 and later models; earlier ones need the `model-context-window-exceeded-2025-08-26` beta header.